**We reach Claude through a cloud provider and hold no direct Claude API credentials. Does that rule out Agent Skills?**

Not necessarily. Using Agent Skills (folders of instructions, scripts, and resources that extend Claude) through the API has two prerequisites, and the first can be met either way: you need credentials for the Claude API, or credentials for a cloud platform that offers Skills. Check that your platform is one that offers them.

The second prerequisite is the same wherever you authenticate. Your request's `tools` array must include the code execution tool, for example `{"type": "code_execution_20250825", "name": "code_execution"}`. Skills depend on that tool, so pick a model that appears in the tool's API support section as well.